**Which imports for a context editing request in Java?**

*My IDE offers two `MessageCreateParams` classes. I'm using the Anthropic Java SDK with Claude Opus 5.6.*

Context editing is enabled with a beta header, so take the class from `com.anthropic.models.beta.messages`. The return type, `BetaMessage`, is in that same package, while `AnthropicBeta` is in `com.anthropic.models.beta`. The header constant is `CONTEXT_MANAGEMENT_2025_06_27`.

```java
import com.anthropic.client.AnthropicClient;
import com.anthropic.client.okhttp.AnthropicOkHttpClient;
import com.anthropic.models.beta.AnthropicBeta;
import com.anthropic.models.beta.messages.BetaMessage;
import com.anthropic.models.beta.messages.MessageCreateParams;
import com.anthropic.models.messages.Model;

void main() {
    AnthropicClient client = AnthropicOkHttpClient.fromEnv();

    BetaMessage message = client.beta().messages().create(
        MessageCreateParams.builder()
            .model(Model.CLAUDE_OPUS_5_6)
            .maxTokens(1024L)
            .addBeta(AnthropicBeta.CONTEXT_MANAGEMENT_2025_06_27)
            .addUserMessage("Hello, Claude")
            .build());
}
```

The call goes through `client.beta().messages()`. This example is a JDK 25 compact source file; on an earlier JDK, put the body inside `public static void main(String[] args)` within a class.